**`id`, `kind`, `label` and `better` in a metric entry**

`id` and `kind` appear in every entry of `metrics`, an optional list in the `_state.json` of a `/claude-api hillclimb` run on a Claude-powered app. Kinds include `binary`, `judge` and `float`. An entry may add `label` or `better`.

```json
"metrics": [
  {"id": "pass",      "kind": "binary", "label": "Pass"},
  {"id": "quality",   "kind": "judge"},
  {"id": "verbosity", "kind": "float",  "better": "lower"}
]
```

When the list is missing, the report takes the union of the grade keys found in the results as its metrics.